**Missing or inaccessible session folder on an SSH host**

If the folder where a saved session ran is gone from the host, or the SSH user can't enter it, that is the first thing to rule out when Claude Desktop fails to resume the session over SSH. The session file comes second: it has to exist under `~/.claude/projects`, and its owner and mode need checking. The message that calls for both checks is `This session's file or folder on the host is missing or didn't pass a safety check.`